**Q: My slide decks are exported to PDF and most of the meaning is in the graphs. Will Claude only see the words?**

Claude reads more than the words. PDF support on Claude Platform lets you send PDF files to Claude, and Claude can read four kinds of content in them: text, pictures, charts and tables. For an exported deck, that covers the slide titles and bullet text as well as the graphs and any tabular figures. You can send the PDF and ask about a trend shown in a chart or a number listed in a table, in addition to what the written paragraphs say.